A pet-adoption service interviews applicants over several turns and wants each reply from Claude as typed data: the next question and the details gathered so far. Its backend is in Go, the shelter portal in PHP, and an admin tool in Ruby, and each has a fragile hand-written JSON decoder.

All three use the SDK helper for message threads, a Claude API beta (header `message-threads-2026-08-12`) that stores the conversation server-side. The helper's structured output replaces the decoders:

- **Go:** point `Params.OutputConfig.Format.Schema` at a struct, and `Send` unmarshals the reply into it.
- **PHP:** name a model class in `outputConfig`, and `send()` sets `parsed` on the text blocks.
- **Ruby:** pass `output_config: {format: MyModel}` to `thread(...)`, then read `reply.parsed_output`.

In every language the format is chosen when the helper is created. A later turn can't switch to another one, so a single shape has to serve the whole interview.